Retrieval Augmented Generation (RAG), the technique of splitting documents into chunks and prompting with only the relevant ones, brings four benefits to applications on the Claude API. Claude can focus on only the most relevant content. The approach scales up to very large documents, and it works with multiple documents. Its prompts are also smaller, so they cost less and run faster.